**Redaction removes more than the text of a memory snapshot**

A tool that reads the hash, byte size or location from snapshots in a Claude Managed Agents (beta) memory store should expect those values to be gone on some of them. Once a snapshot, called a memory version, has been redacted, it reveals neither what the memory said, nor its SHA-256 hash, nor how large it was, nor its path. The emptied fields are `content`, `content_sha256`, `content_size_bytes` and `path`; only these are cleared, while actor and timestamps remain. The operation responsible is RedactMemoryVersion, a `POST` to `/v1/memory_stores/{memory_store_id}/memory_versions/{version_id}/redact`.